"Pages beyond `report.html`" is the part of the claude-api skill's `shared/evals/report/SCHEMA.md` that governs additional views of an eval for a Claude app. It applies when the user asks for something the deliverable does not show; with the lite report, that could be a chart, the diff on the page or a dashboard. The requested view is built as an extra page that sits beside the deliverable and never takes its place. Such a page is made on request only and is not offered unprompted.